**Listing files for one session only?**

*Python, self-hosted Claude Managed Agents. I have a session ID. What call shows that session's files, and is everything in the result fetchable?*

Pass the session ID as `scope_id`. The result isn't all fetchable, because it also includes your own uploads, which can't be downloaded. Each entry's `downloadable` field tells you which ones to keep:

```python
betas = ["managed-agents-2026-04-01", "self-hosted-files-2026-12-09"]

for file in client.beta.files.list(scope_id=session_id, betas=betas):
    if file.downloadable:
        print(file.id, file.filename)
```

The Files API is in preview on self-hosted servers, and `client` must point at your server. After a turn, wait for the `session.files_synced` event before listing, with a time limit, since a session can go idle before its outputs are stored.